**Our organization has custom rate limits on the Claude API. Last week a script went wrong and I got nervous about the bill. What guardrails can we put in place?**

Claude API organizations with custom rate limits should configure two kinds of limits in the Claude Console:

- Spend limits, set on the Spend limits page at platform.claude.com/spending/spend-limits.
- Workspace rate limits, set on the Rate limits page at platform.claude.com/spending/rate-limits.

These limits work as a safeguard against unexpected usage, whether it comes from an errant script like yours or from a leaked API key. This advice is specific to organizations with custom rate limits. Organizations with standard rate limits are instead advised to turn on and configure auto-reload on the Console's Billing page.